Zoom RTMS media message types are the `msg_type` numbers that label each kind of data delivered once a stream is running. The lifecycle document in the Zoom plugin for Claude (anthropics/knowledge-work-plugins) lists five: audio is 14, video is 15, share is 16, transcript is 17 and chat is 18. In the documented flow, this data arrives after the client has completed the media handshake and sent Client Ready (`msg_type` 7) to the signaling WebSocket.